Anthropic's product-management plugin comes with MCP connections, which link it to outside tools that serve as data sources. Its README groups them into seven categories: chat, project tracker, knowledge base, design, product analytics, user feedback, and meeting transcription. Each category has at least one named tool, for example Slack for chat, Notion for the knowledge base, Figma for design and Fireflies for meeting transcription. The plugin is published in the knowledge-work-plugins repository.